"We're only on the Team plan, so this can't be the right menu," Hana told her colleague. She manages a small translation agency and was connecting Claude to the agency's Microsoft logins when a step sent her to a page with the word "Enterprise" in its title.

She was in the right place. "Enterprise applications" in the Microsoft Entra admin center is Microsoft's name for any app an organization integrates. The label has no connection to the Claude plan type, so it does not imply that a Claude Enterprise plan is needed.

Single sign-on (SSO) for Claude with Microsoft Entra ID applies to Team plans, Enterprise plans, and Console organizations with a parent organization. All of them add Claude through **Enterprise applications → New application**. The plan does matter later: Team plans skip SCIM provisioning and can use JIT provisioning instead.